Tool search, in the Claude Platform vocabulary, means discovering tools and loading them on demand. A tool here is a capability that Claude can call while answering a Claude API request, and "on demand" means at the point when the tool is needed. The tool search tool is therefore the one to select when an application's design calls for Claude to find the right tool and bring it in as the work requires it.